**If Postgres moves `"type"` away from the front, does the SDK's quick parsing break?**

*Longtime user of the Claude Agent SDK for Python here. The SDK does a lightweight scan for each entry's tag, and `jsonb` reorders keys. Do I need to put `"type"` first in my own adapter?*

You don't. The `*_from_store` read helpers in the Claude Agent SDK for Python hoist `"type"` to the first key when they re-serialize entries read from a `SessionStore`, the interface for transcript storage backends. The SDK's lite-parse tag scan therefore keeps working even when the backend has changed the key order, as the `jsonb` column in the reference `PostgresSessionStore` does by placing shorter keys first and then sorting by byte order. Your adapter's `load()` only has to return deep-equal entries.